**Q: Do I need `background: true` to get my custom Claude Code subagent running in the background?**

Usually not. When Claude spawns a custom subagent from the main conversation, that subagent starts in the background by default. The `background` frontmatter field covers a narrower case: Claude may ask to wait for a subagent, and setting `background: true` keeps the subagent in the background even then.

```yaml
---
name: repo-auditor
description: Audits a large repository and reports what it finds
background: true
---
```

Add the field when you want a subagent, such as this auditor, to stay in the background regardless of Claude's request to wait for it.